**Second request of the probe self-test returned `input_transformations: []`. Bug?**

No, that is the passing result. The second request in the `drop_block_probe.py` self-test is the honest replay: it resends a conversation containing a `thinking` block with the history unchanged, under the `thinking-binding-controls-2026-08-01` beta. On a model with preserved thinking, such as Claude Mythos 5.2, the block's signature still matches everything sent before it, so the API has nothing to drop and the array is empty. An empty array alone doesn't show that the check is active, though. That evidence comes from the third request, where the first user message is edited and a drop is expected.